`memory_versions.list` returns the change history of a Claude Managed Agents memory store (public beta) as memory versions, the immutable snapshots taken at each mutation. Results are paginated and ordered newest-first. The available filters are `memory_id`, `operation`, `session_id`, `api_key_id`, and the time bounds `created_at_gte` and `created_at_lte`. This Python SDK example narrows the history to deletions:

```python
for v in client.beta.memory_stores.memory_versions.list(store.id, operation="deleted"):
    print(v.id)
```